**Q: I'm writing a string match for Claude's User Profiles API. The code on the billing-not-authorized error details is `user_profile_billing_not_authorized`, isn't it?**

Yes, you have the string exactly. The User Profiles API, which lets a platform register the end customers it serves, defines an object named `UserProfileBillingNotAuthorizedErrorDetails`. That object carries this field:

```
error_code: "user_profile_billing_not_authorized"
```

The field name is `error_code`, and its value is that literal string, all lowercase with underscores between the words. Compare against it as written to recognize a `UserProfileBillingNotAuthorizedErrorDetails` object.